**My Claude Code plugin loaded, but its MCP server is missing and I see "path not read". What happened?**

Claude Code declined to read a server file that the plugin names, and the reason is the file's path. The `path not read` message applies to files that define MCP servers or LSP servers. A typical one looks like this:

```text
mcp-servers path not read: ./sub/../x.json is absolute or has a ".." part
```

The plugin as a whole isn't rejected. Everything else in it loads as usual, which is why it looks mostly healthy, but any server defined in the skipped file is left out. In this example the offending piece is the `..` in `./sub/../x.json`.